**Tool execution handler**

The tool execution handler is the part of a Model Context Protocol (MCP) server that is responsible for actually executing the logic of each tool. In the example weather server for the TypeScript MCP SDK 2.0.0 or higher, it is the async function given to `server.registerTool()` after the tool's name and configuration object. The handler for `get_alerts` begins like this:

```typescript
async ({ state }) => {
  const stateCode = state.toUpperCase();
  const alertsUrl = `${NWS_API_BASE}/alerts/active/area/${stateCode}`;
  // fetch the alerts and return the result
}
```

`NWS_API_BASE` is the constant `"https://api.weather.gov"`.